Effort is one of two factors that lower the number of progress updates, the short notes that Claude writes for a watching user between tool calls. At higher effort, supported models such as Claude Opus 5.6 and Claude Fable 5.2 write fewer of them. The second factor is a long chain of tool calls. Both apply to what you see with the beta `"updates"` value of `thinking.display` on the Messages API. Stating in the system prompt when you want updates is the way to ask for more.